A small robotics company has accounts on both AWS and Google Cloud. Its engineers are building an agent that writes motion scripts for a pick-and-place arm, and they want Claude Mythos 5.1 involved in a setup where a fast model does the routine work and a stronger model steers it.

The setup they describe is the advisor tool, a beta feature pairing an executor model with a higher-intelligence advisor model that gives guidance mid-generation. Between their two clouds, the model lists decide the question. Claude Models on Google Cloud (Anthropic managed) lists Claude Mythos 5.2, Claude Mythos 5.1 and Claude Mythos 5 for the advisor tool through the Messages API, in beta. Claude Platform on AWS lists no Mythos model for it.

The Google Cloud platform fits. Requests there add a tool of type `advisor_20260301` to `tools` and send the beta header `advisor-tool-2026-03-01`.